**Is `disable_parallel_tool_use` broken? The Claude API seems to ignore it.**

*I add it when I send my tool results back, but the conversation already has several tool calls from one response.*

The likely problem is timing: the setting arrived too late in the conversation. `disable_parallel_tool_use` has to be set on the request that returns `tool_use`, meaning the request whose response contains Claude's tool calls. Setting it on a later request has no effect on earlier tool calls.

In your flow, the parallel calls were produced before you added the setting, so the follow-up request that carries your results can't change them. Move it to the earlier request, the one that Claude answers with `tool_use`.